Roughly an order of magnitude is how much structure-prediction confidence filters raise wet-lab hit rates over physics-only filtering, according to published calibration. The same calibration says these filters neither predict affinity nor rank binders by strength. Both the gain and the limit are cited among the binding-evidence caveats in `references/honest-limits.md`, the file that gives Claude dossier wording in Anthropic's binder-gauntlet skill for designing and checking de novo miniprotein binders.